**`canceled` versus `expired` in the Message Batches API**

*I've been treating `canceled` and `expired` as the same thing in my Claude batch results, and I figured `expired` meant the model took too long to answer. Am I right?*

They differ, and `expired` isn't about a slow answer. In both cases the request was never sent to the model. What separates them is the reason:

- `canceled` appears when the user canceled the Message Batch before that request could go to the model.
- `expired` appears when the Message Batch reached its 24-hour expiration while that request was still waiting to go to the model.

One follows from your action and the other from the batch's time limit. Billing is the same for both: you aren't charged for a `canceled` request or for an `expired` one.